The `events` list of `client.beta.sessions.events.send()` is where a user task goes in Claude Managed Agents (beta). The task is an event with `type` set to `user.message` and a `content` list holding a text block. In the Python example for migrating from a Messages API loop, the call sits inside the `with` block, so the event stream is open before the task is sent. `session` is an existing session and `task` is the text.

```python
with client.beta.sessions.events.stream(session.id) as stream:
    client.beta.sessions.events.send(
        session.id,
        events=[{"type": "user.message", "content": [{"type": "text", "text": task}]}],
    )
```